`client.files.retrieve_metadata(file_id)` in the Anthropic Python SDK returns Files API metadata that includes a file's `filename`. When saving a file generated by the Claude API's code execution tool, it works with two other calls: `client.files.download(file_id)` gets the content, and `write_to_file` on that content stores it locally. The `file_id` comes from the code execution tool result.

```python
file_metadata = client.files.retrieve_metadata(file_id)
file_content = client.files.download(file_id)
file_content.write_to_file(file_metadata.filename)
print(f"Downloaded: {file_metadata.filename}")
```